**Seven days, a label or a usage limit: why Claude stopped tending a pull request**

When seven days pass, Claude Code stops the ongoing pull request work that `/ship` or `/steward` started. Merging or closing the pull request stops it as well, and so does a label from PR Steward, the separate agent that an organization sets up. Reaching a usage limit, declining a prompt or hitting an error can cut the work short before any of those. Closing isn't always enough, because work that can't see checks or comments may continue afterward. Claude Code's name for this work is a watch.